**Briefing: what earlier runs taught the Claude Code Migration Kit's survey build prompt**

The survey build prompt in Anthropic's Claude Code Migration Kit, `prompts/05-survey-build.md`, drives Step 4, in which fixers patch build errors round by round. It backs three of its rules with incidents from earlier runs.

**Run 1 and review.** Every fix must pass adversarial review under the contract used in Step 3: separate contexts, and each finding cites a rule or a source line. The prompt concedes that review doubles the cost of each module slice. It also records, citing the Run 1 deviations in RUN-NOTES, that Run 1 skipped the per-file review pass entirely and that the exact class of failure this review catches survived to the compiler.

**Run 3 and the TODO count.** A file's PORT STATUS trailer carries a `todos=` value. Run 3 shipped a trailer that claimed todos=1 where grep said 2. Fixers are therefore told to run this check after writing a file:

```
grep -c 'TODO(port)' <file>
```

The result must equal the trailer's `todos=` value, and the count is redone mechanically, never narrated. As the prompt puts it, "the grep is the receipt, the trailer is the claim."

**Run 3 and hand-relayed builds.** In the same run, the human relayed every build by hand, which the prompt considers fine for 2 rounds but not for 50. Manual building survives as the zero-setup fallback, in which the human runs the following each round and produces the same files under the same contract:

```
[build command] 2>&1 | tee migration/build-output-rN.txt
```